**Q: My understanding is that sentence stems in the `k12-lesson-differentiation` skill only go on the below-grade math worksheet. Correct?**

No. In Anthropic's k12-teacher-skills repository, the skill's math reference puts sentence stems and a vocabulary glossary in all three student worksheets, and it says explicitly "not Below only", citing rubric item O5. These are the skill's UDL (Universal Design for Learning) features.

They are one of three defaults that rule R8 tells Claude to apply silently. The other two are the tier set, which is below / at / above grade level, and the scope, which is the full lesson including the exit ticket. A student working at or above grade level therefore gets the stems and the glossary too.